**If an MCP Working Group agrees on a change to the spec, is that enough for it to go in?**

Not according to the example authority table in SEP-2149 (MCP Group Governance and Charter Template, Final, created 2025-01-15). Working Group (WG) consensus alone settles technical design within the group's scope, but spec changes need more:

| Decision type | Authority level |
| - | - |
| Technical design within scope | WG consensus |
| Spec changes (additive) | WG consensus, then Core Maintainer approval |
| Spec changes (breaking/fundamental) | WG consensus, then Core Maintainer approval plus wider review |

Core Maintainer is one of MCP's org-wide contributor roles. The table is an example, and each WG documents its own decision authority in its charter.